# Worked example: reading a Managed Agents session history

A developer fetches a Claude Managed Agents (beta) session's events with `GET /v1/sessions/{session_id}/events`, which returns them ordered by `processed_at`. This example session contains seven events.

1. **`agent.thinking`.** The agent was making forward progress through extended thinking. The event has only `type`, `id` and `processed_at`, because it signals progress and carries no content.
2. **`agent.mcp_tool_use`.** The agent invoked a tool provided by an MCP server. `mcp_server_name` names the server, `name` names the tool, `input` holds the arguments, and `evaluated_permission` is optional.
3. **`agent.mcp_tool_result`.** Its `mcp_tool_use_id` equals the `id` of event 2, which pairs the result with its call.
4. **`agent.custom_tool_use`.** The agent called a custom tool, one that the client runs. The ids and tool name here are placeholders:

```json
{
  "type": "agent.custom_tool_use",
  "id": "CALL_ID",
  "name": "update_inventory",
  "input": {"sku": "A-17", "count": 4},
  "processed_at": "2026-01-15T09:30:00Z",
  "evaluated_permission": "ask",
  "evaluation": {"type": "always_ask"}
}
```

`session_thread_id`, the third optional field after `evaluated_permission` and `evaluation`, is not set here.

5. **`user.tool_confirmation`.** Because the decision was `ask`, the call waited for this event, which has `tool_use_id` equal to `CALL_ID` and `result` `"allow"`.
6. **`user.custom_tool_result`.** The client ran the tool and reported with `custom_tool_use_id` equal to `CALL_ID`. No fresh `agent.custom_tool_use` sits between events 5 and 6, since an approved call keeps its original id.
7. **`agent.message`.** This is the agent's response. Its `content` array holds text blocks, and it may also hold a `BetaManagedAgentsRedactedBlock`, a placeholder for content withheld by Anthropic model policy.